Two questions remain once a blind comparison of skill outputs has produced a winner: what gave the winning side its edge, and what changes would improve the losing side. Answering them means removing the blindness and looking at both skills along with both execution transcripts, the records of each run. In the skill-creator plugin, this follow-up comes after the blind comparator's decision and is the role of the Post-hoc Analyzer agent.